Marta, a backend developer, pushed a small fix to her pull request and noticed that Claude's second round of comments was much shorter than the first. She wondered whether the reviewer had broken.

Nothing was wrong. Her repository uses Code Review, the managed service in which Claude reviews GitHub pull requests, and it is set to **After every push**. A later review that starts on its own, such as one triggered by a push, concentrates on what changed since the last review. It also posts fewer nits (minor issues worth fixing) and fewer pre-existing findings (bugs that were in the codebase before the pull request).

If Marta wants the wider view again, she can post `@claude review` as a new top-level comment, which makes Code Review cover the whole pull request.